**`claude auth logout` and `ant auth logout` after deploying `forceLoginOrgUUID`**

`claude auth logout` and `ant auth logout` are the first step in moving a developer to an API key once `forceLoginOrgUUID` has been deployed in Claude Code's managed settings. Which one applies depends on the credential:

```bash
claude auth logout   # keyless Console sign-in, run in the shell
ant auth logout      # profile created by ant auth login
```

Logging in to Claude Console again afterward creates the key. The order matters, because Claude Code refuses the session when a profile and an API key are both present on the machine.